**Does `modernize-transform` start writing code straight away?**

No. The command, part of the Code Modernization plugin in Anthropic's claude-plugins-official repository, has a human gate at the end of Step 0. Claude presents a plan and then stops, writing no code until the user explicitly approves, and it uses plan mode if that is available. The plan must cover five things: which source files are in scope, the target structure, which rules and behaviors the new module implements, how equivalence with the old code will be proved, and anything ambiguous that needs a human decision now.